`OrganizationId` in the Enterprise Frontier Safeguards (EFS) CloudFormation storage template takes the Anthropic organization ID, entered exactly as it was given. It does not take the AWS Organizations ID. The IAM roles that the template creates demand an external ID derived from this parameter each time they are assumed, which means a wrong value leaves Anthropic unable to use the roles.